An observability engineer named Tomás feeds Claude Code telemetry into his company's dashboards. He wanted to chart short-lived prompt cache writes separately from long-lived ones, and he had been renaming trace fields by hand so they would line up with other AI tools he monitors.

Claude Code's OpenTelemetry output addressed both needs in version 2.1.300 (October 14, 2026). The `api_request` event gained two fields that split cache writes by lifetime: `cache_creation_5m_tokens` and `cache_creation_1h_tokens`. Tomás can plot each one as its own series.

The same release added OpenTelemetry GenAI semantic-convention attributes to trace spans. Examples include `gen_ai.provider.name`, `gen_ai.conversation.id`, `gen_ai.tool.name` and `error.type`. He can group spans by conversation or tool, and filter failures by error type, using those standard attribute names.